The exemption from the Always allow limit in Claude's Microsoft 365 connector goes to organizations that added the connector for the first time after November 9, 2026, unless they have enabled HIPAA. The limit otherwise stops Team and Enterprise users from choosing Always allow (use without asking) for 11 Outlook, Calendar and Teams tools. In an exempt organization, admins can set each tool to Always allow, Always ask or Blocked, and each user can choose Always allow once an admin has set it. Removing and re-adding the connector usually keeps the original install date, so it usually changes nothing.